App Attest, Workload Identity Federation and CLI sign-in authenticate code to the Claude API without a key. Each gives your code a short-lived access token for one workspace in your organization, so nothing has to be created, copied or rotated. They serve different locations: App Attest covers iOS and macOS apps, Workload Identity Federation covers CI and servers or clusters with an identity provider, and CLI sign-in covers your own computer.